**Reference: which keys send events in the `ant beta:sessions connect` terminal view**

Some actions in the terminal view of `ant beta:sessions connect`, the `ant` CLI command that follows a Claude Managed Agents session live, send an event to the session. Others only change what you see.

**Actions that reach the session**

| Action | Event sent |
| --- | --- |
| Enter | `user.message`, carrying your input |
| Esc, while the agent is running | `user.interrupt` |
| Answering **Allow tool call?** | `user.tool_confirmation` |

Because Enter sends, a message of several lines needs Alt+Enter or Ctrl+J for each line break.

The **Allow tool call?** prompt replaces the input line when a tool call is waiting for approval. That happens under an `always_ask` policy, and under `auto` when the server reaches no determination. The choices are **Yes**, **No**, and **No, and tell the agent why**. A reason that you type travels in the event's `deny_message`.

**Actions that change the display**

- Ctrl+O toggles detail, meaning tool inputs and results, token usage, and status events. Launching with `--verbose` or `-v` turns detail on from the start.
- Page Up and Page Down move through the transcript. Once you scroll up, the view stops following new output until you press End.

**What the screen shows**

Messages and tool calls arrive live, and every call is listed with its duration and outcome. The status bar reports one of three states: running, idle, or waiting for your approval. For a session that is `terminated` or has been deleted, the view is read-only.